An IT administrator at a mid-sized law firm is helping attorneys connect their legal research subscription to Claude. One lawyer has a question he cannot answer, and he needs to know where the written guide is and whom to contact.

For the CoCounsel Legal connector for Claude, which brings Westlaw Deep Research to CoCounsel Legal subscribers, there are two places to turn. The documentation is at https://legal-mcp.thomsonreuters.com/docs/connector-guide. Support is available by email at cocounselsupport@tr.com.

Both appear under the Links heading of the plugin's README, which is in Anthropic's claude-for-legal GitHub repository at `external_plugins/cocounsel-legal/README.md`. The administrator can read the connector guide first and write to the support address if the lawyer's question remains open.